"Thin" describes the body of every Claude Managed Agents webhook, the HMAC-signed POST that Anthropic sends to your HTTPS endpoint when a resource changes state. Such a body holds the event type and resource IDs only, and this is deliberate. Fields such as `outcome_evaluations`, `stop_reason` and credential secrets should not be expected in it. The handler uses the ID to fetch the resource, as this Python SDK (Flask) fragment does through the beta namespace:

```python
event = client.beta.webhooks.unwrap(
    request.get_data(as_text=True),
    headers=dict(request.headers),
)
if event.data.type == "session.status_idled":
    session = client.beta.sessions.retrieve(event.data.session_id)
```

For `stop_reason`, list the session's events instead, since the session object has no such field.